**Sourcegraph connector for Claude: it has 13 tools, correct? Names?**

Correct, the Sourcegraph connector's listing in the Claude marketplace shows 13 tools. In alphabetical order, they are:

- `commit_search`
- `compare_revisions`
- `deepsearch`
- `deepsearch_read`
- `diff_search`
- `find_references`
- `get_contributor_repos`
- `go_to_definition`
- `keyword_search`
- `list_files`
- `list_repos`
- `nls_search`
- `read_file`

Note that `deepsearch` and `deepsearch_read` are two separate entries in that count. The connector that supplies these tools links Claude to Sourcegraph's code intelligence APIs, which the listing says enable semantic code search, symbol lookup, file retrieval and repository navigation.